# Decision guide: what to do when a streamed Claude reply stops

A Python app that streams from the Claude Messages API reads text from `stream.text_stream`. Once the loop ends, `stream.get_final_message()` returns the reply, and its `stop_reason` says why Claude stopped. The choice of what to do next follows from that value or from the error that was raised.

| Outcome | Action |
|---|---|
| `anthropic.APIError` or `httpx2.TransportError` | Try to resume from the saved text. |
| `stop_reason` is `None` | The stream ended early with no error, so treat it as an interruption and try to resume. |
| `"end_turn"` | Keep the reply as complete. |
| `"max_tokens"` or another value | Mark the reply as incomplete. |
| `"refusal"` | Discard the text and clear it from the screen. |

Version 1.0 and later of the SDK install `httpx2`, while earlier versions use `httpx`. To send the `None` case down the same path as the two errors, define an exception named `Interrupted`, catch it with them, and raise it after the loop:

```python
final = stream.get_final_message()
if final.stop_reason is None:
    raise Interrupted("ended early")
```

**Is resuming available?** Sending the saved text in a second user message and asking Claude to continue works only for text, and only on Claude 4.6 and later models. Error recovery in the streaming docs covers earlier models. An app that gives Claude tools can stream tool calls as well, but this resume method is for text.

**What if resuming fails?** When the app cannot resume, or the resumed stream stops before finishing, it can offer to send the user's question again. If a refusal was the cause, it should also remove the text from the screen.